An engineer's plan cites code from two separate repositories, and he wants the real lines to appear in the page without copying them by hand. The packer of the html-plan plugin (anthropics/claude-plugins-community), `pack.mjs`, does the filling. It fills blocks that carry `src=`, and the code excerpts behind call rows (the lines of a `doc-calls` tree that end in `@ path:line`), by reading from the folder given with `--root`. When `ref=` is set, it reads from git instead.

```html
<doc-code src="server/src/mail/send.ts" lines="20-34" hl="27">
  <doc-pin line="27" tone="warn" title="Throws on a refused address">The worker must catch this.</doc-pin>
</doc-code>
```

`--root <repo>` can be repeated, so he passes it once per repository. With several roots, the packer looks in each in the order given, and then beside the page.